**Does connecting a folder to Cowork upload the whole thing to the cloud? And is it used for training?**

Your folders stay on your computer. With Claude Cowork in the cloud, where the work runs on Anthropic's servers, Claude fetches a copy of just the file that a task needs in the cloud. It reaches only folders you've connected, through the Claude Desktop app while that app is open. When you delete a session, the copies Claude fetched are deleted too, per Anthropic's data retention practices.

Training is controlled by a setting. Whether your conversations are used to improve Claude follows "Help improve our AI models," which you'll find in Settings > Privacy.